The trace turn, a single message in a case's recorded conversation, holds output artifacts in the claude-api skill's eval format. Whichever turn produced the artifact gets it in its `attachments` list:

```json
{"role":"assistant","content":"...","attachments":[{"kind":"html","ref":"baseline/out/case_3.html"}]}
```

The runner writes the file under the variant directory, which is `baseline` in this example and `v<N>` for later variants. The `ref` path is relative to the flow root, `.claude/hillclimb/<flow>/`, so it begins with the variant directory's name.